**`claudeCode.claudeProcessWrapper`**

`claudeCode.claudeProcessWrapper` names the executable that the Claude Code VS Code extension uses to launch the Claude process. It has no default value. When the extension has a bundled binary, that binary's path is handed to the executable as its first argument. If your build of the extension includes no binary for your platform, point the setting at a `claude` binary that you installed separately.

```json
"claudeCode.claudeProcessWrapper": "/path/to/claude"
```